A landscaper with six crews gets forty vendor bills a month and wants each one recorded so that her job costs make sense at year end. Anthropic's small-business plugin, in the GitHub repository anthropics/knowledge-work-plugins, has a skill called ap-processor for this kind of accounts payable work. The skill includes a reference file, coding_rules.md, whose stated purpose is "Getting each bill to the right account, class, and job." Coding a bill means assigning it those labels in the ledger. The file sets an order of evidence, a threshold for coding automatically, rules for splitting a bill across jobs, a table of categories that routinely go wrong, and rules for recurring bills. The plugin's README says it does not provide financial or tax advice and that the owner should review its outputs before use.